**I have Claude for Excel installed. That should cover the reserve review and the filing memo too, right?**

Only part of it. Claude Academy's reserve review workflow calls for two add-ins, Claude for Excel and Claude for Word, and both need to be installed. They handle different stages. Claude for Excel is where you fix the reserve workbook, with the file open, after the initial review conversation has flagged the formula problems. Claude for Word is where the filing narrative gets written, for example the reserve adequacy section and the methodology change disclosure.

Install the Word add-in before you reach the memo stage. The conversation from Claude for Excel carries into Claude for Word, so the draft picks up from the workbook fixes you just made.